**Core Maintainer duties in the MCP project**

Core Maintainers of the Model Context Protocol (MCP) steward the project's design principles and roadmap, and they hold to long-term restraint in how the protocol evolves. Contested and cross-cutting technical questions are theirs to decide, as are governance matters, under the project's decision process. They represent MCP externally, plan succession and watch the health of the community. Attendance is a duty as well: the Core Maintainer meeting takes place every two weeks, and they also attend Steering Group meetups.